The adoption dashboard at a retail chain has two panels: a table of Claude use per person and a chart of overall activity. On the day its backend moves to Claude API version `2026-10-21`, the table loses its email column and the chart goes empty.

Both panels read field names that the Claude Enterprise Analytics API has stopped returning in `2026-10-21`. Each has a direct replacement:

| Report | Old name | New name |
| --- | --- | --- |
| Per-user usage and cost reports | `actor.email` | `actor.email_address` |
| Activity summaries | `summaries` | `data` |

The table should take the address from `actor.email_address`, and any panel built on the per-user cost report needs the same edit. The chart should read the activity summaries from `data`. Falling back to the old names won't help on this version, because the responses leave them out entirely.